**A validate-plugins run from first script to outputs**

The validate-plugins action in anthropics/claude-plugins-community validates Claude plugin marketplaces through a numbered sequence. A local run executes seven scripts from `$ACTION_PATH/scripts/`, where `ACTION_PATH` is `.github/actions/validate-plugins`.

1. `00-detect-changes.sh` runs first.
2. `11-validate-invariants.sh` follows with the invariants, the action's static rules. Two of them concern only per-file repos, which store one entry per file: I6 expects `plugins/<x>.json` to have `.name == "x"`, and I7 expects the PR to leave the assembled `marketplace.json` without direct edits.
3. `20-validate-cli-marketplace.sh` comes third, for the canonical schema check.
4. `30-validate-cli-external.sh` covers external plugins.
5. `40-validate-cli-local.sh` covers changed in-repo plugin folders.
6. `41-validate-aux-files.sh` covers auxiliary JSON files such as `.mcp.json`.
7. `90-report.sh` is last.

Used as a GitHub action, validate-plugins exposes five outputs. Three describe what changed: `changed-entries` is a JSON array of entry names, `changed-folders` is a JSON array of folder paths, and `changed-external` is a JSON array of `{name, source, strict}` objects. The other two describe the outcome: `result` is `pass` or `fail`, and `report-path` gives the path of the markdown report.

One field in `changed-external` has a specific default. Its `strict` value is `false` only when explicitly set, and an entry where it is absent or null is treated as strict.